**Q: My Claude app keeps failing a handful of eval cases. Can I just add the wording from those cases to the system prompt so it handles them?**

You can, but it is the fastest route to overfitting. When you hill-climb a Claude-powered app (change something, rerun a fixed eval, repeat), the cases are divided into a train split, whose transcripts you study, and a held-out test split. Specific nouns or phrases pasted from train cases into the prompt lift the train score and do nothing on held-out cases.

Write the change about the failure behavior, not the failure content. If several train cases fail because the app answers before checking a tool result, describe that pattern and its fix, and leave the product names and questions from those cases out of the prompt.